`summary_and_intent` is the variable that holds Claude's reply text in Anthropic's Python ticket classifier. It is filled from the first block of `message.content` whose `type` is `"text"`, or with `""` if the Claude API response has no such block. Two `re.search` calls, each using `re.DOTALL`, then look for the `<summary>` and `<intent>` tags inside it.

```python
summary_and_intent = next(
    (block.text for block in message.content if block.type == "text"), ""
)
summary_match = re.search(
    r"<summary>(.*?)</summary>", summary_and_intent, re.DOTALL
)
intent_match = re.search(r"<intent>(.*?)</intent>", summary_and_intent, re.DOTALL)
```